**Switching the dictation language in Claude for iOS or Android**

*I picked English when I first set up speech input in the Claude app, but now I'd like to speak Spanish. Where's that setting hiding?*

It is in Settings, under the options for dictation, the feature that converts your spoken prompts to text. The path is the same in Claude for iOS and Claude for Android:

1. Open the side menu and tap the gear to reach Settings. You may see your initials or photo there instead, and you tap that.
2. Tap "Voice and dictation."
3. Under Dictation, tap "Language."
4. Choose the language you prefer, which in your case is Spanish.

Spanish is a supported dictation language, and like every language other than English, it is in beta.